An extraction script might guarantee that Claude calls a tool by requiring the call in the request itself. Pointed at Claude Fable 5.2, that script gets a 400 error back. The cause is the `tool_choice` parameter: its types `any` and `tool` force a tool call, and the model with ID `claude-fable-5-2` rejects both of them. The script has to stop sending those two types before it can run on this model.